Why save `state`, `nonce` and the code verifier in the user's session after `auth.claude.com` has already accepted your pushed authorization request, the back-end POST to `/v1/oauth/par`? In the Sign in with Claude beta, the work that follows the user's approval still depends on them. The back end has to confirm that the callback's `state` matches and check `iss`, present the verifier when it trades the code, and validate the resulting ID token. Those tasks are Steps 2, 3 and 4 of the flow, and they run on the stored values.